Two waiting periods gained meaning in Claude Code 2.1.84, released March 26, 2026. After roughly 45 seconds, a background bash task that seemed stuck on an interactive prompt raised a notification. After 75+ minutes away, a returning user was encouraged to run `/clear`, which avoided needless re-caching of tokens for a stale session. The second behavior is called the idle-return prompt.